The quick-start request for Claude Platform's legacy Usage and Cost API fetches an organization's daily usage over 7 days. It has three query parameters and two headers:

```bash
curl "https://api.anthropic.com/v1/organizations/usage_report/messages?\
starting_at=2025-01-08T00:00:00Z&\
ending_at=2025-01-15T00:00:00Z&\
bucket_width=1d" \
  -H "anthropic-version: 2026-10-21" \
  -H "x-api-key: $ANTHROPIC_ADMIN_KEY"
```

Admin API credentials are required. The API is supported for Claude Console organizations, and the Usage and Cost Analytics API (beta) is meant for new integrations.